# Handoff note: requesting analytics access from a Claude Enterprise primary owner

**To:** the primary owner of our Claude Enterprise organization
**From:** data engineering

We plan to pull token usage and spend from the Usage and Cost Analytics API, which is in beta. A Claude Enterprise organization authenticates with a key that has the `read:analytics` scope, and the primary owner is the person who sets that up.

**What we need from you, in claude.ai:**

1. Turn on the Analytics API.
2. Create the `read:analytics` key there, after the API is on.

**One choice before step 2.** If reports should cover all child organizations under our parent organization, the key has to be created at the parent organization level.

**What this key is not for.** Credentials follow the organization type:

- A Claude Console organization sends a Console Admin API key or some other Admin API credential, for instance an access token with the `org:admin` scope.
- On Claude Platform on AWS, and on Claude Models on Google Cloud (Anthropic managed), requests are authenticated with that platform's own credentials.

**What we will call with it:**

| Endpoint | Returns |
| --- | --- |
| `GET /v1/organizations/analytics/usage` | Token counts and request counts |
| `GET /v1/organizations/analytics/cost` | Cost in USD |

Because the API is in beta, every request we send to either path includes `anthropic-beta: analytics-usage-cost-2026-08-24` together with an `anthropic-version` header.